Anthropic announced on November 10, 2026 that its partners can embed their apps directly in Claude. The result is that a person and Claude can work in one tool, on one screen, with no need to switch between tabs. The feature depends on the connector: where a connector supports it, the user can open the tool next to the conversation or expand it to fill the screen, and can then ask Claude to work alongside them and make changes in the tool directly.